The Zoom Meeting SDK for Linux, a C++ library for headless meeting bots, has four system requirements as given by the `meeting-sdk/linux` skill of the partner-built Zoom plugin in anthropics/knowledge-work-plugins. The operating system must be Ubuntu 22+, CentOS 8/9 or Oracle Linux 8. The processor architecture is x86_64. The compiler is gcc/g++ with C++11 support, and the build tool is cmake at version 3.16 or later.